# Questions and Answers: Checks, Margins and Credit Rows

These answers describe the formatting reference of the 3-statement-model skill in the GitHub repository anthropics/financial-services.

**How does the Checks tab show results?**
Conditional formatting fills each cell by its content. Cells containing a pass indicator are green, those containing a fail indicator are red and those containing a warning are yellow. A difference cell equal to 0 has a light green fill, and any other difference has a light red fill.

**Which margin results count as errors?**
Two do. Gross Margin under 0% is an ERROR that calls for a review of COGS (cost of goods sold), and Net Margin exceeding Gross Margin is an ERROR signaling a formula issue.

**Which results are warnings or flags?**
Gross Margin over 80% is a WARNING to verify revenue/COGS, and EBITDA Margin over 50% is a WARNING because it is unusually high. EBITDA Margin under 0% is a FLAG for operating losses. Net Margin under 0% is a FLAG for net losses, which may be acceptable in a growth phase.

**What does a margin row look like?**
It is indented, italic and rounded to 1 decimal place. Subtle yellow flags a negative trend for review, while a positive trend stays unformatted or takes subtle green. A margin below the peer average may be highlighted for discussion.

**How are credit metrics set apart?**
A thin border runs above them, under which sits a bold "CREDIT METRICS" header. Leverage multiples read like 2.5x, with 1 decimal and an "x" suffix, and percentages have 1 decimal and a "%" suffix. Parentheses around Net Debt mean it is negative and the company holds a net cash position.